A logistics company runs an agent that plans multi-day warehouse restocking across many steps. To steer its format, the developer's code writes the first few words of Claude's reply into the request and lets the model continue from there. Now she wants a stronger model for these long jobs.

Claude Opus 4.6 fits the workload. Anthropic launched it on February 5, 2026 for complex agentic tasks and long-horizon work, and described it at launch as its most intelligent model for those purposes.

Her formatting trick will not carry over, though. Writing the start of the model's reply yourself is called prefilling an assistant message, and Claude Opus 4.6 does not support it. Before pointing the restocking agent at Claude Opus 4.6 on the Claude API, she needs to find every place her code supplies a partial assistant reply and remove that prefill.